Telling developers to sign in to a new Claude Enterprise organization does not always give them an account. If signing in through single sign-on creates nothing and each person needs a manual invitation, the organization's SSO is configured as login-only. The way to avoid this during a Claude Code migration from Claude Console is to turn on JIT or SCIM provisioning first and send developers to log in afterward.